A researcher explaining a project needs to say what the field knows and where the gap lies, what the problem is, what is new about the approach, how the work will be steered, and why this person should do it. Those needs map to five parts: Setting, Problem Statement, Your Approach (novelty, plus the influence of Skill 3's optimization function), Strategy (fixed vs. floating parameters, decision points, risk mitigation, adversity contingencies) and Why You (advantage, lab expertise, passion and alignment, timeline and resources). The Bio-Research plugin's scientific-problem-selection skill calls this the narrative arc, Phase 2 of Skill 8, Integration and Synthesis.